**Q: A teammate submitted some rollup rules in TRES Finance and they're sitting there waiting. Can the plugin look them over without going through the whole proposal flow?**

It can. Mode B of the tres-rollup-review skill, in the TRES Finance plugin for Claude Code, is a standalone review of a submitted rule or of existing pending rules. It fetches pending rules with this query and produces a per-rule findings summary:

```graphql
query PendingRollupRules {
  subTransactionRollupRule(status: "Pending", limit: 50) {
    totalCount
    results { id name interval startDate endDate status rule createdBy createdAt }
  }
}
```

The status filter is title-case: `"Pending"`, `"Active"` or `"Disabled"`. If `totalCount` is 0, the skill tells Claude to say "No pending rollup requests in this org" and stop.